Before committing to a cloud setup, the lead engineer of a farm-equipment maintenance planner checks one requirement: the team's request-timing code must wrap its calls to Managed Agents. The candidates are the two Google Cloud offerings and Amazon Bedrock.

The tool for the timing code is Anthropic SDK middleware, which runs around each request the client sends. For Managed Agents it has beta status and covers all models on exactly three platforms:

- Claude API
- Claude Platform on AWS
- Claude Models on Google Cloud (Anthropic managed)

Among the candidates, only the Anthropic-managed Google Cloud offering is on that list. On Claude Models on Google Cloud (Google managed) and Amazon Bedrock, middleware support is listed for the Messages API alone. Even on a supported platform, the timing code measures the client's calls to the Managed Agents API and not the model calls the agent makes inside its loop.